Someone with only an individual account can't file the application that a vendor's link opens in Anthropic's Verification Portal for zero data retention or Enterprise Frontier Safeguards (beta). The filing is made from a company organization on the Claude API, by a person signed in with a work address on the company's email domain. If other organizations are already linked to it in the portal, that person needs the same standing in every one of them. The required role, in the main organization and the linked ones alike, is Organization Admin.